**Set up GitHub Actions workflows** is an option shown by `/install-github-app`, the Claude Code command for quick setup of the Claude Code GitHub Action. Selecting it leads to a list of two workflows: one that responds to `@claude` mentions and one that reviews pull requests. Deselect either if you don't want both. Declining the workflow setup stops with only the Claude GitHub App installed, and you can run `/install-github-app` again later. A repository that already has `claude.yml` gets an update prompt in place of the list.